**Q: I'm debugging live with Claude Code and the waits between responses break my flow. Is there any way to make Opus answer quicker?**

Yes, Claude Code has fast mode, a high-speed configuration for supported Opus and Fable models. It makes the model up to 2.5x faster, and in exchange you pay more per token. On the Anthropic API it works with Fable 5.2, Opus 5.5 and Opus 5 (research preview for Opus 5). Live debugging and rapid iteration are the interactive kinds of work it is meant for. Run `/fast` to turn it on when you need the speed, then turn it off again once cost matters more to you than latency.